**What does `/web-setup` do with my GitHub token?**

*Before I confirm this prompt in Claude Code, I'd like to know where my `gh` token goes. I also assumed I'd still need the Claude GitHub App for my repos.*

Once you confirm the `/web-setup` prompt, Claude Code sends your GitHub CLI (`gh`) token to Anthropic. Anthropic stores it encrypted with your claude.ai account. Your cloud sessions, the Claude Code sessions that run on cloud infrastructure, use that token for GitHub access until it expires or you remove it.

The Claude GitHub App isn't needed on this route. A cloud session that you start yourself can access any repository the token can access, so check what your token reaches before confirming. On Team and Enterprise plans, an Owner must turn on Quick setup before the command is available.